**Questions and answers: who approves a connection in the Anthropic Sandbox Runtime?**

*Can srt filter traffic without launching the workload?*
Yes. `srt proxy` runs the HTTP proxy of the Anthropic Sandbox Runtime (srt) and nothing more, with no sandboxed child, for hosts whose workload runs elsewhere. The command `bun run build:srt-proxy` builds it as a single-file executable named `srt-proxy`.

*What approves requests in that mode?*
A separate process called the decider does. The proxy talks to it over an inherited descriptor and forwards a request only on its approval. Incoming connections arrive on a listening socket supplied by the host, and each CONNECT is terminated inside the proxy process. The decider protocol, command line and security model are documented in `docs/srt-proxy.md`.

*How does the library decide for a wrapped command?*
It applies a fixed order. A match in `network.deniedDomains` denies first. A match in `network.allowedDomains` then allows. Next, `network.strictAllowlist` denies. After that, a match in the per-command list registered for the id that the connection presents allows. Last, the ask callback, an optional function given to `SandboxManager.initialize`, decides; with no callback the connection is denied.

*What is a per-command list, and how does it change or end?*
It is an additional allow list attached to one invocation's `commandId` through `SandboxManager.registerCommandNetworkLists`. A second registration under the same id replaces the first. `unregisterCommandNetworkLists` removes it and is a no-op when the id has no list, while `reset()` drops every registration at once. The example in the project's README unregisters on the child's `exit` event and on its `error` event, the latter for a child that never started.